The canva-creator skill is the one-shot campaign executor of Anthropic's small-business plugin: a finished brief goes in and a complete campaign comes out. It is meant for the moment an owner hands off an approved brief or points at one. Its listed trigger phrases are "run this brief," "execute the campaign," "turn this brief into posts," and "build the campaign from the plan we approved." Day-to-day posting without a brief is outside its role and belongs to the social-content-engine skill, which owns the standing calendar.